Small investment teams facing financial documents full of charts and graphs saw analysis shrink from 4+ hours to minutes in an example from Anthropic's November 2025 article "Building AI agents for startups." Claude's vision capabilities handled the documents. Hundreds of companies could be compared at once automatically, and client queries averaged 30 a day. The platform was BlueFlame, which Anthropic said let small teams do institutional-scale analysis that previously required large technical departments.